Claude Platform on AWS supports the advisor, a model that an executor model consults for guidance, in beta through the Messages API and through Managed Agents. Fifteen models are listed for each:

- Claude Fable 5.2, 5.1 and 5
- Claude Opus 5.6, 5.5, 5, 4.8, 4.7 and 4.6
- Claude Sonnet 5.6, 5.5, 5 and 4.6
- Claude Haiku 5.5 and 4.5

Claude Mythos 5.2, Mythos 5.1, Mythos 5 and Mythos Preview appear for the advisor on the Claude API but not here.